Before adopting a new write-up for portfolio changes, an operations manager at a wealth firm wants to know what the document will contain and in what order. The Rebalance Rationale Memo template in Anthropic's Claude for Financial Advisors plugin has these sections:

- 1: Client Objective & IPS Reference
- 2: Trigger for Action
- 3: Adjustments & Rationale
- 4: Tax & Cost Considerations
- 5: Alternatives Considered
- 6: Client Restrictions Honored
- 6a: Open Data-Quality Items
- 7: Approval

IPS refers to the client's investment policy statement. That makes eight sections, although the numbering ends at 7, because Open Data-Quality Items is numbered 6a. The memo moves from the client's goal to the reason for acting, then to the adjustments, their costs, the options set aside, the limits respected, any doubts about the numbers, and finally sign-off.